An engineer on a contract-review tool has just stopped re-uploading the conversation on each Claude API call by using a message thread. He now plans to remove the `cache_control` markers, reasoning that text no longer sent is text no longer processed.

That would be a mistake. A message thread lets calls after the first send only new messages, but it caches nothing, and the model still reads the whole conversation. Prompt caching does a separate job: a cache read skips reprocessing the prompt's prefix, which lowers time to first token on every call that reads it.

The two features remove different parts of the wait. Caching spares the model from re-reading the prefix, and the thread spares the upload. He should keep caching on and measure the thread on top of it, comparing caching alone against caching plus thread.